# How the offline installer changes Claude Desktop on 3P

Claude Desktop on third-party (3P) comes in a standard package and an offline package. The offline installer exists for networks that can't reach `downloads.claude.ai`, and on Windows or Linux it can also take the place of a standard package that is already installed.

The two packages differ in where two components come from: the VM workspace bundle and the Claude CLI binary. A standard install fetches both from `downloads.claude.ai`. The offline installer ships with both built in, and they are verified against checksums compiled into the application. Sessions can therefore start with no connection to Anthropic at all. The cost is file size, since offline installers are much larger than standard ones.

Automatic updates need separate attention. An air-gapped network gives the app no route to the update feed, so administrators set `disableAutoUpdates` to `true` and move the fleet forward by distributing each new offline installer through their MDM (device management system). The setting has a second effect in Claude Desktop 19.28495.1 or later: while it is `true`, the app doesn't turn to `downloads.claude.ai` for any component that the offline installer already includes.

One other request remains, the fetch of the model catalog, which must be turned off or mirrored inside the network. After both updates and the catalog are handled, an air-gapped deployment needs only one outbound destination (egress) to run sessions: the inference provider. In version 19.28495.1 or later, the app's diagnostic report in that configuration doesn't test `downloads.claude.ai`.